Selecting fewer agents is how an administrator keeps risk detection under its daily spend limit on a self-hosted Claude Managed Agents server. Once the limit has been reached, wait for the reset at 12:00 AM UTC, and then either start a check with **Run check** or wait for the daily one. The console reports this situation as "Risk detection limit reached", and the page can also display **Couldn't check any sessions**.